Structured outputs, the Claude API feature that holds responses or tool inputs to a JSON schema, are supported on these models:

- Claude Fable 5, 5.1 and 5.2
- Claude Mythos 5, 5.1 and 5.2
- Claude Opus 5.6, 5.5, 5 and 4.8
- Claude Sonnet 5.6, 5.5 and 5
- Claude Haiku 5.5 and 4.5

Four earlier models support them as well: Claude Opus 4.7, Claude Opus 4.6, Claude Sonnet 4.6 and Claude Opus 4.5. In a CMEK organization, the Claude Fable and Claude Mythos models are excluded.